**Since `web_fetch` in Managed Agents only opens URLs it has already seen, I figured I could drop `allowed_domains`. Any reason not to?**

Keep it set. In Claude Managed Agents (beta), the already-seen rule lowers the odds that injected text assembles a URL carrying private data, but it doesn't close off every route. New URLs can still enter the session through end-user text, search results, fetched pages and custom tool results. Any URL the agent fetches can carry data to the site it points to, so `allowed_domains`, the allowlist of sites for the tool, remains a security control.

If you also use the Messages API, note that it has a comparable URL validation rule, but its list of accepted sources is different.